**Q: I saw something called Rippit while browsing Claude's plugins. What is it for?**

Rippit is a plugin in the Claude marketplace, and its job is to give Claude a data platform to work on. Its listing summarizes the purpose in one line: "Load, store and run bulk AI analysis on large datasets, with every row read." That covers three things. Data gets loaded into Rippit, it is stored there, and AI analysis is run over it in bulk. The phrase "every row read" refers to coverage, since the analysis is applied to each record in a dataset. Someone holding a large collection of tickets, calls or documents would add Rippit so that Claude has a place to keep that data and analyze all of it.